**I noticed something called view-pdf inside the PDF Viewer plugin for Claude. My guess is that it's meant for more than just displaying a file, like highlighting and stamping too. Is that correct?**

That is correct. The `view-pdf` skill in the PDF Viewer plugin is an interactive PDF viewer, and its description says to use it when the user wants to open, show, or view a PDF and collaborate on it visually. The visual work that the description names includes annotating, highlighting, stamping, filling form fields, placing a signature or initials, and reviewing markup. Displaying the document is therefore the starting point, and the collaborative actions take place on it.